Mushroom foragers ask a field-guide app about toxic look-alikes. The app runs on `claude-fable-5-2`, and its developer wants `claude-opus-4-8` to pick up any question that the first model declines on policy grounds.

The Claude API's server-side `fallbacks` parameter handles this by re-running the declined request on the named model within the same call. It is a beta, so the TypeScript call goes through `client.beta.messages.create` with a `betas` value:

```typescript
const response = await client.beta.messages.create({
  model: "claude-fable-5-2",
  max_tokens: 16000,
  betas: ["server-side-fallback-2026-07-01"],
  fallbacks: [{ model: "claude-opus-4-8" }],
  messages: [{ role: "user", content: "How do I tell these two species apart?" }],
});
```

If the developer later generates species pages in bulk through the Batches API, `fallbacks` must be left out there, because the Batches API rejects it. The parameter is also unavailable on Amazon Bedrock, Vertex AI and Microsoft Foundry, and is not listed for Claude Platform on AWS.